**Questions and answers: data handling and restricted models on Claude in Microsoft Foundry**

*Which special data handling arrangements can a Foundry customer request?*
There are two. One is Legacy zero data retention, abbreviated Legacy ZDR. The other is HIPAA readiness.

*Is Legacy ZDR automatic?*
No. It is open to eligible customers, who must request it, and Anthropic has to approve the request.

*Who is HIPAA readiness for?*
It serves organizations that handle protected health information (PHI). Claude in Microsoft Foundry counts as an eligible service when the organization meets the requirements.

*Do some models require retention?*
Yes. The models designated Covered Models, which include Claude Opus 5.6, come with a 30-day data retention requirement. The exception is a customer that qualifies to use them with zero data retention, and the account team is the place to ask whether you do.

*How do the Mythos models fit in?*
Claude Mythos 5.2, 5.1 and 5 have limited availability on Foundry and are hosted on Anthropic only, meaning inference runs on Anthropic infrastructure. Claude Mythos Preview is a research preview, and access on Foundry goes to invited customers.

*Can I use the Compliance API or Admin API through Foundry?*
Neither is supported there. The same is true of the Models API, the Message Batches API, Claude Managed Agents and the advisor tool, even though most Claude features do work on Foundry.